Nadia manages an engineering group that runs Claude Code on Amazon Bedrock. Before she lets the team try auto mode, she asks whether anything looks at what Claude is about to do, or whether she must switch on such a review herself.

In auto mode, Claude Code by default asks Amazon Bedrock to check Claude's actions before they run. These are the auto mode checks.

Subagents come with exceptions. Claude Code doesn't request the checks for subagents on Sonnet 4.5, Opus 4.1, or older models. Setting a subagent's `model` field to the full ID of a newer model, such as Sonnet 5, gets it checked. Subagents on Haiku 4.5 and Opus 4.5 are checked only on Claude Code v2.1.341 or later.

On a direct connection with v2.1.319 or later, `/status` shows whether the checks are running for the main conversation.